At a ski resort, agents update lift schedules and snow reports, and the operations developer needs to know when the duty manager's tablet should display an approve-or-refuse prompt.

Claude Managed Agents (beta) holds a tool call for your client's permission in two cases. The first is the `always_ask` permission policy. The second is the `auto` policy, when the server reaches no determination about the call. In either case the client answers, granting or refusing, with a `user.tool_confirmation` event that names the call by `tool_use_id`. In Python, granting a pending call whose ID is `event_id` looks like this:

```python
client.beta.sessions.events.send(
    session.id,
    events=[
        {
            "type": "user.tool_confirmation",
            "tool_use_id": event_id,
            "result": "allow",
        }
    ],
)
```

The tablet needs this path even if every tool uses `auto`, since an undetermined call still waits on the client.